**Q: Setting aside Bubble's own AI features, what are people on the platform making with Claude?**

A: Bubble's Claude case study reported that builders on the no-code platform were shipping Claude-powered apps of their own, including chatbots, content generation tools and document analysis workflows. Agency partners were building Claude-powered templates and plugins that other Bubble users can deploy, which the case study says makes adoption compound. On the trend, Claude API integrations on Bubble had moved upward over the year before the case study, and Q1 2026 was the strongest quarter to date at that point.